A recruiting-tools developer points a job-description generator at a different Claude model, and the requests start failing. The workspace is on Legacy ZDR (Zero Data Retention), and the new model is one that requires data retention.

A Legacy ZDR workspace can use such a model only if Anthropic has authorized the organization to use that model under Legacy ZDR. Without the authorization, requests to the model fail.

Two other workspace types can carry the traffic. One is a workspace that uses Enterprise Frontier Safeguards (EFS), the beta offering that gives eligible organizations ZDR and writes Sealed Safety Data to storage they own. The other is a workspace on Anthropic-managed storage, where Anthropic stores encrypted copies of prompts and responses. The developer chooses according to whether those stored copies are acceptable.